**How to build messages in the Claude PHP SDK for API version `2026-10-21`**

Each message role has its own class in the PHP SDK release for Claude API version `2026-10-21`. These steps update code that constructs message objects.

1. **Find every `with()` call.** `MessageParam::with()` and `BetaMessageParam::with()` still exist, and each hands back the class matching the `role` you pass. Calls that use named arguments can stay as they are.

2. **Fix positional calls.** `role` has moved to the first position. Either swap `content` and `role`, or call `with()` on the role's class, which has no `role` parameter:

   ```php
   // Before
   MessageParam::with('Hello, Claude', 'user');

   // After
   UserMessageParam::with('Hello, Claude');
   ```

   Search for these by hand, because PHPStan does not warn about the `UnhandledMatchError` that the old order throws. If `content` is a list or `role` is an enum case, the failure is a `TypeError`.

3. **Move `fromArray()` and `withContent()`.** Written as `MessageParam::fromArray()` or `(new MessageParam())->withContent()`, they end in "Call to undefined method". The role's class has both and sets `role` itself.

4. **Check the beta-only fields.** `clearAt` and `outputConfig` live on `BetaSystemMessageParam` alone. If you pass them to `BetaMessageParam::with()` for a user or assistant message, they are dropped. References to the enum `BetaMessageParam\ClearAt` become `BetaSystemMessageParam\ClearAt`.

5. **Rename the content types.** Replace `MessageParam\Content` with `MessageContentParam` and `BetaMessageParam\Content` with `BetaMessageContentParam`. PHPStan annotations follow the new names, so `ContentShape` becomes `MessageContentParamShape`.

The standard classes are in `Anthropic\Messages`, and the beta ones are in `Anthropic\Beta\Messages`.